**`disableDeploymentModeChooser` in exported profiles**

`disableDeploymentModeChooser` was written into certain exported profiles starting with Claude Desktop v4.23118.0 (2026-11-05). When a profile was exported from Setup with Deployment mode set to Third-party only, the export also set this key. The purpose was to make earlier versions of Claude Desktop hide Claude.ai sign-in too.